**Q: Building a status panel from Claude's progress updates. What does my reader code have to get right?**

A: There are three things to cover. Progress updates in Claude's thinking feature arrive as blocks, and the Claude API documents where those blocks sit, so write your lookup to match the documented placement. The blocks also have documented streaming behavior, which matters if the panel refreshes while the response is still arriving. The third item is responses that stop early. Code that reads progress updates should handle that case and shouldn't count on every response running to completion. Anthropic's progress updates reference describes placement, streaming and early stops. It also lists which models write progress updates, since only some Claude models do.